**Where do I find the artifacts space, and which plans get it?**

Open it from the sidebar in the Claude app. The artifacts space is the dedicated area for viewing artifacts, the shareable apps, tools and games that Claude builds from a description. When Anthropic announced the space on June 25, 2025, it listed it as available to Free, Pro, Max and Ultra users, so the Free plan was included at that time. Anthropic later added an update to the same announcement, dated July 31, 2025, noting availability on Team and Enterprise plans.